Does registering an AWS KMS key with Claude Platform have to be done by hand in a browser? It doesn't. After the key has been created in AWS, the remaining work for customer-managed encryption keys (CMEK), which is adding the key and attaching it to a workspace, can be written as a script. The interface for that on Claude Platform is the Admin API, offered as the alternative to the Claude Console steps. Keep in mind that an attachment is permanent.